**Providers whose model refusal can move a request**

A user who never listed any backup models may still see Claude Code retry a request on another model after the provider refuses the chosen one. Four providers can prompt this: Microsoft Foundry, Google Cloud's Agent Platform, Amazon Bedrock, and the Anthropic API. Two more, Claude Models on Google Cloud (Anthropic managed) and Claude Platform on AWS, can prompt it on Claude Code v2.1.354 or later. The switch works independently of a configured fallback model chain and shows as `Switched to <fallback> because <model> is not available`.